**Thousands of leads, a human skims each one**

A trade-show organizer's agent researches potential exhibitors on the web using Claude Fable 5. Staff glance over every result anyway, so the developer would accept slightly weaker answers for a much lower bill, without changing models.

The setting to try is effort, a level chosen per request on Claude Platform that trades cost for intelligence. Anthropic ran Claude Fable 5 on WideSearch, DeepWideSearch, BrowseComp and GDPval. At `low` effort, the model gave up 1 to 3 points and cost a third to a half less per task.

That range holds for this model on those four benchmarks. Elsewhere, lower effort scored up to 34 points worse, depending on the task and the model. Public benchmark tasks may also have appeared in training. The developer should run a sample of exhibitor searches at `low` and at the default, then compare accuracy and cost per task.